Freelance designer Hana has finished a portfolio theme and wants it in the official WordPress.org theme directory. She has never been through review and would like to find out beforehand what reviewers might object to.

WP Repo Standard, a plugin in the Claude marketplace, includes a submit command for this stage. It prepares a WordPress plugin or theme for the WordPress.org plugin or theme directory and sees it through review:

```
/wp-repo-standard:submit
```

As the listing describes it, submit audits three things against what reviewers flag: the code, the readme and the package. That audit answers Hana's question, because it checks her work for the issues that come up in review. The command covers themes as well as plugins, so her theme falls within its scope, and a plugin author heading for the plugin directory would use the same command.